**Streaming, thinking UI and stops: what each one buys**

Streaming sends a Claude API reply as it is generated, and UI during thinking gives the user something to see before the answer starts. The Claude Cookbook's latency optimization guide (November 2, 2026) credits this pair with getting something on screen sooner without changing task time. A different job falls to the turn cap (a limit on model calls per task), the last-call message (text appended to tool results just before that cap) and the timeout. Those three bound the worst case, and on the guide's example agent they did so at almost no cost.